**Is it true Windsurf hit 10,000 users in its first two days?**

Yes, according to Anthropic's case study on the company. Windsurf, the AI coding platform with an AI-native IDE (Integrated Development Environment) and the Cascade agent, reached 10,000 users within two days of launch. By the end of week two, the count had climbed into the hundreds of thousands. The case study attributes this early adoption to Windsurf's integration of Claude.